**The `get_quote` definition versus the `get_quote` function**

`get_quote` names two separate things in Anthropic's Python customer support example for the Claude API. One is the tool definition sent to Claude, which computes nothing: it signals to the application that the tool should be used with whatever arguments Claude specifies. The other is an ordinary Python function in the application, and that function produces the premium. This split is how client-side tool use works.

```python
def get_quote(make, model, year, mileage, driver_age):
    """Returns the premium per month in USD"""
    time.sleep(1)
    return 100
```

The function shown is a stub with a fixed result.